# Worked Example: A Reporting Team Builds a Database Agent Skill

A team wants an Agent Skill, a `SKILL.md` file of instructions that an agent loads on activation, for its database work.

**Setting the scope.** The wish list has three items: run queries, format the results and administer the database. Since a skill, like a function, should wrap one coherent unit of work and compose well with others, the team keeps querying and formatting together. Administration is left out, as a skill covering it too would probably be doing too much.

**Gathering material.** For an LLM to synthesize the draft from, the team collects its internal documentation, runbooks and style guide, along with API specifications, schemas and configuration files. It adds code review comments and the issue tracker, which capture recurring concerns and reviewer expectations. It also includes version control history, particularly patches and fixes, where patterns show up through what actually changed, and real failure cases with their resolutions.

**Running the draft.** The final reports look correct, but the team reads the execution traces too and finds wasted steps. It checks them against three common causes:

- A vague instruction led the agent through several approaches before one worked.
- An instruction that didn't apply to the task at hand was followed anyway.
- One step offered many options and no clear default.

**Revising.** The team rewrites those passages. A single execute-then-revise pass like this one noticeably improves a skill's quality, and complex domains often benefit from several, so a second round is scheduled.